A data engineer runs a home-built tool server on his laptop so that Claude Code can query his team's catalog. The server loads a large index first and needs about 45 seconds to come up. With only 30 seconds allowed to connect, it kept missing the window.

His program is a local MCP server, meaning one that runs on his own machine and offers tools to Claude through the open MCP standard. Claude Code 2.1.359 (January 5, 2027) doubled the startup allowance for slow local MCP servers, giving them 60 seconds to connect instead of 30. The release named exceptions: the longer wait does not apply if you set `MCP_TIMEOUT`, or if you pass `--mcp-config` in `-p` and SDK runs. If his environment still sets `MCP_TIMEOUT`, or his `claude -p` script passes `--mcp-config`, those runs don't get the new 60 seconds.